**Q: I'm building a coding agent on Claude Managed Agents, and I believe every resource has to be attached before the session starts. True? And which tutorials fit this work?**

That belief is mistaken. The CMA_explore_unfamiliar_codebase tutorial shows how to add resources to a session that is already running, using `sessions.resources.add`, and it also teaches grounding an agent in a codebase. A second tutorial suits the rest of a coding workflow: CMA_orchestrate_issue_to_pr teaches multi-turn steering through the chain issue → fix → PR → CI → review → merge, including recovery in the middle of that chain. Both appear among the guided tutorials in the launch-your-agent example bank, collected 2026-06-14.